**My Claude Code plugin ships a Node MCP server as `server.js`. How do I declare it and refer to that file?**

You can define the server inline in the plugin's manifest, `.claude-plugin/plugin.json`, under the `mcpServers` key. To reach a file that's part of the plugin, use the `${CLAUDE_PLUGIN_ROOT}` variable in the path:

```json
"mcpServers": {
  "deploy-api": {
    "command": "node",
    "args": ["${CLAUDE_PLUGIN_ROOT}/server.js"]
  }
}
```

In this example, `deploy-api` is the server entry's name, `command` is the program to run, and `args` passes it the path to `server.js` in the plugin root. On Claude Code v2.1.281 or later, `claude plugin validate` also checks inline entries like this one.